A bike-share operator installed Claude's path to its dock telemetry under the name `docks-tunnel` with Kustomize, and the engineer wonders how to adapt teardown commands written for something called `mcp-tunnel`. The commands for removing an MCP tunnel in Claude Enterprise follow a few conventions, unless a step says otherwise.

Helm commands assume `values.yaml` and the name `mcp-tunnel`. Docker Compose commands are run from the install's deployment directory. An install with another install name substitutes that name for `mcp-tunnel` throughout its steps and commands, including on linked pages. Argo CD and `kubectl apply` installs, Kustomize included, use the Helm instructions wherever their own tool has none.

So this team follows the Helm instructions with its own name, for example:

```bash
kubectl -n docks-tunnel scale deployment/docks-tunnel --replicas=0
```